Three questions about Claude API spend map to three report groupings. What caching costs in dollars is answered by `token_type`. How much already batches is answered by adding `service_tier`, except in a Claude Enterprise organization, where that split is unavailable. What web search, code execution and sessions cost appears in separate `cost_type` rows named `web_search`, `code_execution` and `session_usage`.

```
GET /v1/organizations/analytics/cost
  group_by[]=model
  group_by[]=cost_type
  group_by[]=token_type
  group_by[]=service_tier
```

All of these belong to the cost endpoint of the Usage and Cost Analytics API.